**Silence for a few hours, then a `session.error`**

Hours pass on the primary thread of a Claude Managed Agents (beta) session with async tools. The status reads `running`, no call needs your answer, and then a `session.error` event arrives and the thread idles with `retries_exhausted`. A message or an interrupt would have ended the wait earlier. The cause is a server pause of scripts after a non-budget stop, triggered by a large amount of output that the agent hasn't read. The pattern doesn't occur after an `exhausted` error from outside a model request, since the server then ends paused scripts.